A home service business has office work to do around each job: new leads need an answer, open estimates need chasing, customers need a text reminding them of their appointment, and the company wants more Google reviews. The Claude marketplace lists a plugin for these four tasks, working with Jobber, Housecall Pro and ServiceTitan. That plugin is called Zapier for Home Services.